Marisol teaches evening programming classes at a community college, and her students set up their Linux laptops on a slow shared classroom connection. She wanted to know how much data each person would pull down when installing Anthropic's command-line coding tool.

Anthropic's changelog gives the figure for Claude Code: on Linux x64, the native install download fell from about 340 MB to about 75 MB. Auto-update downloads shrank by the same amount on that platform. The reason is that the native binary, the executable file that gets downloaded, is now compressed with zstd, a compression format.

For a class of students on Linux x64 machines, Marisol can plan around roughly 75 MB per install or auto-update instead of roughly 340 MB. Those numbers are stated for Linux x64 only.